An operator who watches queue statistics for an environment on Claude Models on Google Cloud (Anthropic managed) needs no worker-level access. Calls to `GET /v1/environments/{environment_id}/work/stats`, `GET /v1/environments/{environment_id}/work` and `GET /v1/environments/{environment_id}/work/{work_id}` are all authorized by `environments.get`, which makes `roles/claude.viewer` enough for the task. If that operator tried `GET /v1/environments/{environment_id}/work/poll` under the Viewer role, Google Cloud would return HTTP 403, since polling falls under `environments.processWork`.